"I saw more projects on my screen than that," a brand designer tells her administrator after reading a summary of a move she agreed to. The administrator took the number straight from the organization's activity records and wonders whether it is wrong.

The number came from `project_count` in the Compliance API activity `design_project_statement_accepted`. That activity, available through `GET /v1/compliance/activities`, records a member at a HIPAA organization choosing to move Claude Design projects to claude.ai artifacts after being shown a statement about the move.

`project_count` is how many projects were on the migration's list at the moment the member made that choice. It does not count what was on screen, and the member's page may have shown more projects, so both people can be right. The field is optional and is absent where there was no list, so the summary should leave it blank in that case and not print zero.